**Destroying `anthropic_workspace_member` and `anthropic_workspace_service_account`**

`anthropic_workspace_member` and `anthropic_workspace_service_account` are Anthropic Terraform provider resources for workspace membership. Running `terraform destroy` on the first removes the user from the workspace. On the second, it removes the service account from the workspace, with one exception: in the organization's default workspace, destroy only sets the account's role back to `workspace_user`, so the service account isn't removed there.